Custom tools in the Claude Agent SDK are the option for collecting structured input from users. They let a developer build forms, wizards or multi-step workflows. These go beyond the multiple-choice format of `AskUserQuestion`, the tool through which Claude asks clarifying questions with a set of options to choose from.